**Development Partner Program and commercial training data**

The Development Partner Program is the program through which a customer of Anthropic's commercial offerings chooses to let Anthropic train models on its data, such as Claude Code sessions. Those offerings include the Anthropic API, the Console, and Claude for Work on the Team and Enterprise plans. Unless the customer chooses to participate, Anthropic will not use chats or coding sessions from these products to train its models. One separate exception applies: materials that someone explicitly reports to Anthropic, or that fall under another explicit opt-in to training, may be used for training.